A backend developer approved Claude's SharePoint uploads once while working in one repository, then noticed that a different repository never prompted her. On the remote build server, though, the prompt returned in each new session.

Both results follow from how Code sessions in Claude Desktop 20.12914.0 or later treat write tools of the local Microsoft 365 connector. Choosing **Always allow** adds an allow rule for the tool, here `sharepoint_upload_file`, to the user's Claude Code settings, so it covers every project. On an SSH host or in WSL, an approval covers only that session. From Claude Desktop 20.24353.0, **Always allow** on an SSH host can also cover later sessions on that host.

The option doesn't exist for the eight send tools, `outlook_delete_event`, `outlook_respond_to_event`, or `outlook_set_vacation`. After choosing it, text Claude reads can trigger the tool with nobody asked.